One slow call followed by quick ones is the expected pattern when a new JSON schema goes into service on Claude Opus 4.8. The extra wait on the opening call is the Claude API compiling the structured outputs schema into a grammar. The speed of the follow-up calls comes from the cached result of that work. Claude Mythos Preview and all other models numbered 5.5 or lower handle schemas through the same grammar compilation and caching.